Rosa runs operations at a mid-sized landscaping firm. Every time she asks Claude to draft a project estimate, she first pastes in three pages explaining how her company measures sites, prices labor and words its terms. She has seen that Anthropic offers ready-made skills for Excel, PowerPoint and PDF, but none of them holds her firm's estimating method.

What fits her need is a custom skill. Custom skills for Claude are specialized expertise packages that an organization creates itself to teach Claude its own workflows, domain knowledge and best practices. Anthropic's pre-built skills come from Anthropic, whereas a custom skill comes from Rosa's company and carries what that company knows. To make one, her developer creates a directory containing a `SKILL.md` file, with a name and description in YAML frontmatter and the estimating method written out below as markdown instructions.